**Input token counts that exceed what the application sent**

After switching a slow custom tool to reply first and deliver later, a developer may see input tokens higher than the tool's own text explains. The extra comes from short text that the Claude API inserts and counts as input. Part of it scales by line: 40 lines of delayed output gain between 40 and 80 tokens. This is how async tools work, and it affects running results (`status: "running"`) as well as late results, with the per-line addition applying to late results.